**A colleague told me message threads only work through a special SDK object. We have our own request layer and don't want to replace it. Is he right?**

He isn't. The SDK thread helper is a convenience, and message threads (a beta feature of the Claude Messages API that lets you send only new messages each turn) work without it. Add a `thread` field yourself from cURL, the CLI, or an ordinary SDK request. The first turn sends the full conversation with:

```json
"thread": {"type": "create"}
```

Later turns send only the new messages with:

```json
"thread": {"type": "continue", "previous_message_id": "<previous id>"}
```

Here `<previous id>` is the `id` of the previous response. Every request also needs the `message-threads-2026-08-12` beta header. Your layer must keep its own copy of the conversation so it can replay after a `thread_not_found` 404.